**Q: To let Anthropic use our Azure key for Claude, do I grant a role on the whole vault? Which role, and what can Anthropic do with it?**

Grant it on the key itself, not the vault. For Claude customer-managed encryption keys (CMEK), the role is **Key Vault Crypto Service Encryption User**, assigned to the `anthropic-cmek-client-us` service principal. In the Azure portal:

1. Open your key vault, select **Keys**, and open the key.
2. On its **Access control (IAM)** tab, click **Add > Add role assignment**.
3. Select the role on the **Role** tab.
4. On the **Members** tab, select `anthropic-cmek-client-us`.
5. Finish with **Review + assign**.

The role lets Anthropic's application read the key's metadata and use the key to wrap and unwrap other keys.